The Rivet Event-Driven API Orchestrator guide in the partner-built Zoom plugin for Claude sets out a high-level flow of five steps for a Node.js backend built with Rivet:

1. Instantiate one or more Rivet module clients.
2. Register webhook event handlers.
3. Start receiver(s) and expose `/zoom/events` endpoint(s).
4. Call typed endpoint wrappers from event handlers.
5. Persist state/tokens and return user-visible results.

Following these steps produces one service that both handles Zoom webhook events and performs Zoom REST API actions.